Who decides how much Claude Sonnet 4.6 thinks? In one mode the developer sets it manually through `budget_tokens`; that is extended thinking, inherited from earlier models and deprecated on Claude Sonnet 4.6. In the other mode the model makes the choice, with the developer steering it through the effort parameter. This second mode, supported on Claude Sonnet 4.6 and not deprecated, is called adaptive thinking.